In Anthropic's `k12-lesson-plan-creation` skill (anthropics/k12-teacher-skills), `rendering/claude-artifact.md` gives each lesson document its own page of the Design canvas, with a plain name such as "Lesson plan", "Student materials" or "Observation template". All of a document's artboards, one per printed sheet, stay on that canvas page, so exporting one page's artboards gives exactly that document. Claude writes the canvas's settings first: the full list of artboards in order, the canvas pages, and which page the canvas opens on, which is the first document's. The artboards follow, one batch per document.